**Organization settings > Connectors: adding a custom connector**

On Claude Team and Enterprise plans, **Organization settings > Connectors** (claude.ai/admin-settings/connectors) is where an Owner, or on Enterprise a member whose custom role includes managing the organization's libraries, adds a remote Model Context Protocol (MCP) server as a custom connector. Select **Add** or **Add connector**, then the custom connector option, choosing **Web** if asked for a type. Enter the server URL and click **Continue** if it appears. Check or enter the name, choose how people sign in, supply any credentials, keep **Detected** options unless the server's documentation says otherwise, and click **Add**. The service is unverified, so review security and privacy guidance first.